Token counts in a comic-script editing tool look far too high after a writer trades several messages with the agent. The tool's C# backend adds each incoming usage notification to a running sum.

The addition is the bug. In Claude Managed Agents (beta), a `session.usage` event carries a cumulative snapshot, the same totals that the session object holds, so each new event should replace the stored figures. The snapshot contains the `usage` object (`Usage` in C# and Go), with fields such as these:

```json
{
  "input_tokens": 5000,
  "output_tokens": 3200,
  "list_cost": { "amount": "187", "currency": "USD" },
  "active_seconds": 342.5
}
```

Here `"187"` is a whole number of cents, or $1.87 so far. The snapshot also includes the session's `budget` (`Budget` in C# and Go), its spend cap, if the session has one, so the handler has to cope with its absence.